**Lab exercise: find the lifetime bug in this MCP helper (Go)**

The function below collects tools from an MCP (Model Context Protocol) server for the beta tool runner in Anthropic's Go SDK, the component that loops between Claude and your tools. Find the mistake before reading on.

```go
func loadTools(ctx context.Context) []anthropic.BetaTool {
    mcpClient := mcpsdk.NewClient(&mcpsdk.Implementation{Name: "my-app", Version: "1.0.0"}, nil)
    session, err := mcpClient.Connect(ctx, &mcpsdk.CommandTransport{Command: exec.Command("mcp-server")}, nil)
    if err != nil { log.Fatal(err) }
    defer session.Close()

    var tools []anthropic.BetaTool
    for mcpTool, err := range session.Tools(ctx, nil) {
        if err != nil { log.Fatal(err) }
        tool, err := mcp.NewBetaTool(mcpTool, session)
        if err != nil { log.Fatal(err) }
        tools = append(tools, tool)
    }
    return tools
}
```

*Solution.* The conversion is right. Each item from `session.Tools(ctx, nil)` goes through `mcp.NewBetaTool(mcpTool, session)`, which yields an `anthropic.BetaTool` and an error, and the error is checked. Nothing translates schemas or results by hand, since the SDK does that work.

The flaw is where `defer session.Close()` sits. It fires when `loadTools` returns, which is before any runner has started, and the session has to stay open until the runner is done. Move the `Connect` call and its `defer` into the function that runs the conversation, and finish that function like this:

```go
runner := client.Beta.Messages.NewToolRunner(tools, anthropic.BetaToolRunnerParams{BetaMessageNewParams: params, MaxIterations: 5})
message, err := runner.RunToCompletion(ctx)
```

Here `client` is the Anthropic client and `params` is an `anthropic.BetaMessageNewParams` value holding the model and messages.

*Follow-up.* Does the rule change if the program consumes the run differently? It does not. `RunToCompletion()` suits simple one-shot use, `All()` iterates over each message in the conversation, and `NextMessage()` advances one step at a time. With all three, the session must remain open until the runner has finished.